**`autoModeEnabled` and allowed send tools**

`autoModeEnabled` controls whether tasks in Claude Desktop offer Auto mode: they do only if it is `true`. This matters when an administrator sets the local Microsoft 365 connector's send and calendar tools to `allow` in `toolPolicy` so that Auto mode's safety classifier decides on calls. If the key isn't `true`, the `allow` removes the prompt and nothing checks the calls. The same `allow` also lets a mod's own calls to the tool run with no prompt and no check, in Auto mode too.